# What a Claude Tag Bundle credential is

A Bundle credential in Claude Tag is a secret that a Bundle keeps for some outside service. A session that uses the Bundle sends requests to that service, and Claude Tag attaches the credential to them. The session itself is never handed the secret.

An organization stores such a secret through Create Bundle Credential, a beta endpoint of the Claude API:

```
POST /v1/organizations/claude_tag/bundles/{bundle_id}/credentials
```

The one path parameter, `bundle_id`, identifies the Bundle that receives the credential. Bundle identifiers begin with `capp_`.

## What changes once the credential exists

Each credential names a set of hosts and, optionally, paths. Sessions that use the Bundle can then reach those hosts and paths with any HTTP method, and Claude Tag adds the credential to the requests.

In an Anthropic-hosted environment there are exceptions. The behavior does not cover Claude's fetch tool, and it does not cover API requests or Git operations on GitHub.

## How the secret is treated

Two properties shape how the endpoint is used. First, creation does not try the secret against the service, so a successful response shows that the secret was stored and says nothing about whether the service accepts it. Second, the secret cannot be read back. No response contains header values, a Basic authentication username or password, a Google Cloud service-account key file, or an RSA private key.